An organization-only Sign in with Claude app (beta) is an OAuth app limited to members of your Claude Console organization. It goes live without a review by Anthropic. To set one up, select your organization under **Who can link** on the app's **Settings** tab and save; the status then reads **Active**. If a later change to the app is under review, members can keep signing in during that review.